**New to the `ant` CLI. I'd like code reviewers to see what a pull request would change in our Claude agents before it merges, without touching anything live. What should I run?**

Have the pull request job run this:

```bash
ant apply --dry-run .
```

Normally `ant apply` creates and updates Claude API resources from files and records their IDs in the lockfile, `claude-lock.json`. With `--dry-run`, it prints the plan and exits, so nothing is applied and the lockfile isn't written. Reviewers can read what would be created or updated.

Treat the output as information only. The command exits 0 even when the plan is blocked, for example because a resource was edited in the Claude Console. A passing job therefore doesn't prove the plan can be applied, and someone has to read the output.